**Retrying after a summary fails to arrive**

An unchanged history and a free slot for another attempt are what remain when a summary requested alongside a running Claude conversation returns without a compaction block. In the Python snippet, `pending` holds the in-flight request and is cleared whatever the result was, which permits a fresh request. The condition that guards the swap is the `stop_reason` check, carried over unchanged from the regular compaction loop into background compaction (Messages API beta, `compact-2026-09-04`).

```python
if pending is not None and pending.done():
    summary = pending.result()
    if summary.stop_reason == "compaction":
        history[:sent] = [{"role": "assistant", "content": summary.content}]
    pending = None
```

Here `sent` counts the messages that the request held.